A startup sells a contract-drafting assistant built on Claude in Microsoft Foundry, and its customers use Claude through that product every day. An engineer who wants Anthropic programs to apply there opens Anthropic's Verification Portal, ready to enter the ID of the company's Azure subscription.

That is the wrong route for this setup. Ordinarily, an organization links an Azure subscription by proving that it administers it, and the link covers Claude in Microsoft Foundry. The exception is an organization whose own customers use Claude through its product on Foundry. Such an organization should not link the Azure subscription itself. Its Anthropic account team links the Foundry organization instead. The engineer should therefore leave the subscription unlinked and contact the startup's Anthropic account team to have the Foundry organization linked.